`output-300k-2026-03-24` does nothing on Claude Sonnet 5.6. This beta header raises the output limit for batch requests on Claude Sonnet 5.5, but the newer model doesn't offer extended batch output. As a result, a request to Claude Sonnet 5.6 with `max_tokens` (`maxTokens` in Java and PHP, `MaxTokens` in C# and Go) above the standard limit returns an error. Applications that send the header should keep batch output within the standard limit.